A music-mastering service lets artists chat with Claude while a track is processed, and the finished loudness report arrives minutes later. The developer wants one simple rule for assembling the message that delivers it.

This is an async tool call on the Claude Messages API. The call is first answered with a `tool_result` that has `status: "running"`, and any result sent for that call afterward is a late result. The ordering rule for a late result is results first and everything else after.

```json
{"role": "user", "content": [
  {"type": "tool_result", "tool_use_id": "MASTER_CALL_ID", "status": "completed", "content": "Mastering finished."},
  {"type": "text", "text": "Can you make the chorus brighter?"}
]}
```

With text or an image ahead of the result, the request returns a 400 `invalid_request_error` containing `` `tool_result` blocks must come before other content ``. Content in a `user` message directly before also counts, since the API merges consecutive `user` messages.